A law clinic student who has to build an IRAC memo for a case, meaning one organized by Issue, Rule, Application and Conclusion, can get the structure laid out and the open research points marked without being handed the reasoning. Setting up a case analysis memo or writing up one's own analysis are the other situations this covers. The tool for it is `memo`, a skill in the legal-clinic plugin (Claude for Law School Clinics) that Anthropic publishes in the anthropics/claude-for-legal repository on GitHub.